# Timeline of a Win32 Session with the Zoom Video SDK

The partner-built Zoom plugin for Claude lays out the order of operations for a native Win32 app that uses the Zoom Video SDK on Windows. The sequence has a setup phase and a phase triggered by the user's click.

**The dialog opens.** The app's dialog procedure, the function that receives the dialog's messages, handles `WM_INITDIALOG` by initializing the SDK and populating the device lists.

**Setup, in order:**

1. The app calls `CreateZoomVideoSDKObj()`.
2. It initializes the SDK with params.
3. It creates and registers `CustomZoomDelegate`, a class that derives from `IZoomVideoSDKDelegate` and receives the SDK's callbacks. The delegate must implement all 80+ callbacks. Two of them are `onSessionJoin()` and `onUserVideoStatusChanged(IZoomVideoSDKVideoHelper* helper, IVideoSDKVector<IZoomVideoSDKUser*>* userList)`.
4. It joins the session.

**The user clicks start video.** A `WM_COMMAND` message carrying `IDC_START_VIDEO` reaches the dialog procedure. The procedure calls the manager object's `StartVideo()`, looks up the window handles (HWNDs) of the self and remote video panels with `GetDlgItem`, and hands them to the preview and remote-subscribe methods. Three SDK calls do the work:

- `startVideo()` transmits your camera.
- `startVideoCanvasPreview(selfHwnd)` lets you see yourself.
- `subscribeWithView(remoteHwnd)` lets you see others.

The self-view call is made on an `IZoomVideoSDKVideoHelper*`, which comes from `getVideoHelper()` on the `IZoomVideoSDK` object, held here in `m_pZoomSDK`:

```cpp
IZoomVideoSDKVideoHelper* videoHelper = m_pZoomSDK->getVideoHelper();
ZoomVideoSDKErrors ret = videoHelper->startVideoCanvasPreview(hwnd);
return ret == ZoomVideoSDKErrors_Success;
```

A return value equal to `ZoomVideoSDKErrors_Success` means the call succeeded.

**Video appears.** In the final stage the SDK renders directly to the HWNDs. This SDK-rendered approach is called the Canvas API.